Pattern 40 ("One-line-proof-too-clean") in the math-olympiad plugin's verifier_patterns.md tests a proof's key step as a general lemma against a 2×2 counterexample. Its example is the false lemma "rank depends only on monomial support". The matrix [[1,1],[1,1]] has rank 1 and the matrix [[1,1],[1,−1]] has rank 2, although both have the same support. The specific case in the example still held, because sgn(π) = f(S)·g(T) factors, and the file identifies that factorization as the real proof.